Two engineers at a logistics firm checked the same Claude Code plugin catalog on their own laptops and got different complaints. One saw only `Invalid input`, while the other saw `Invalid string: must start with "./"`. They wondered whether they had two separate bugs.

Both messages came from one mistake: an entry in `.claude-plugin/marketplace.json`, the file that defines a plugin marketplace, had a relative-path `source` without the leading `./`. Before Claude Code v2.1.285, `claude plugin validate` printed the generic `Invalid input` for this mistake, the same text it uses when a `source` matches no source type. From v2.1.285 it names the missing prefix. Anyone on an older version who sees `Invalid input` should therefore check relative paths as well. Changing `"plugins/routing"` to `"./plugins/routing"` fixes it; `"."` and a bare name under `metadata.pluginRoot` need no prefix.